**Does a session with the Zoom plugin's debug-zoom-integration skill end with a way to confirm the fix worked? I believe verification is part of it.**

It is. Verification steps are the last of four parts that the debug-zoom-integration skill specifies as its output. The skill, which ships in the partner-built Zoom plugin in the GitHub repository anthropics/knowledge-work-plugins, lists them in this order:

1. Most likely failing layer
2. Ranked hypotheses
3. Short fix plan
4. Verification steps

The first part names the layer of the Zoom integration that is probably at fault. The hypotheses are ranked, so the candidate explanations come in an order. The fix plan is specified as short, and the verification steps follow it.